Someone who wants to ask news questions in Claude and receive answers drawn from nos.nl can use a connector built for that purpose. Its marketplace listing describes the answers as "based on the best of nos.nl" and presents it as a way to view the latest news. The connector is named NOS, and its page in the Claude marketplace is claude.com/marketplace/plugins/nos.